Every morning Priya opens Claude Code and pastes in the same briefing: her open issues and a summary of what changed in the codebase overnight. After lunch she picks up an earlier conversation and pastes it again.

A `SessionStart` hook removes that chore. Hooks are handlers that Claude Code runs automatically at set points, and the `SessionStart` event fires both when Claude Code starts a new session and when it resumes an existing one. It suits loading development context, such as existing issues or recent changes, and setting up environment variables.

Her script can return the briefing as `additionalContext`:

```json
{
  "hookSpecificOutput": {
    "hookEventName": "SessionStart",
    "additionalContext": "Active issue: #4211 Migrate to OAuth2"
  }
}
```

A hook that only adds context can skip the JSON, because Claude Code adds a `SessionStart` hook's plain-text stdout to Claude's context.